**Replace or combine: two running blocks, two treatments**

A conversation that uses async tools on the Claude Messages API can contain two kinds of unfinished result. The *first running result* is the immediate answer to a call, with `status: "running"`. A *progress update* is a late result, sent afterward for the same call, that reports output while the work continues.

The distinction matters when an application omits one of Claude's responses from `messages`, perhaps because it was empty or because `max_tokens` cut it off partway through a tool call. The most recent `user` message then remains the end of `messages`, and any new result belongs inside it. A message holds only one result per call, so an existing block for that call has to be reconciled with the new one.

When the existing block is the first running result and the final result arrives, the final result takes its place alone. Identifying details such as the job ID are carried into it:

```json
{ "type": "tool_result", "tool_use_id": "toolu_01", "content": "Job 12: 227 passed, 1 failed: test_login" }
```

The API would accept a single block containing both texts. The risk lies in how Claude reads it: leftover wording that says the work is still running can lead Claude to call the wait tool, `wait`, and not report the outcome.

A progress update is handled the opposite way. It carries real output, which is lost if the block is simply overwritten. The replacement block contains the output of both results and takes the `status` of the new one, whether that result is running or final. Phrases like "so far" are safe to keep there, since the API tells Claude the `status` of a late result.